Pairing an executor model with an advisor model needs a second look when the executor is upgraded from Claude Fable 5.1 to Claude Fable 5.2. An advisor such as Claude Opus 5.6 or Claude Fable 5.1 is not accepted there. For the advisor tool, a `claude-fable-5-2` executor takes either `claude-fable-5-2` itself or `claude-mythos-5-2`, the same model offered to verified organizations, and nothing else.